**Q: I'm the only finance person at a small nonprofit, and month-end plus board prep eats my week. Would the Givebutter app for Claude help with that, or is it just for looking up donors?**

A: It covers both jobs. On the donor side, the Givebutter app for Claude can find and summarize donor and contact records, along with giving history and engagement. On the reporting side, Givebutter lists pulling numbers for board updates, grant reports and end-of-month reconciliation among the app's uses. The app connects your Givebutter fundraising account to Claude, so you request those figures in conversation rather than exporting them first. Your month-end reconciliation and board preparation are two of the three reporting tasks that its marketplace listing names.